A spreadsheet-analysis assistant runs a simple loop: call Claude, run the tool it asked for, append the result, and send the entire conversation again. Nothing is ever summarized or removed. The developer is about to write a counter that tells Claude how many tokens it has left at each step.

No counter is needed. Task budgets on the Claude API (beta, header `task-budgets-2026-03-13`, supported on models such as `claude-haiku-5-5`) give Claude a countdown that the server injects. When a loop resends the full uncompacted history on every request, it should omit the optional `remaining` field and let the server do the tracking. In Python, the configuration needs only `type` and `total`:

```python
output_config = {
    "task_budget": {"type": "tokens", "total": 64000},
}
```

Passing `remaining` becomes useful if his own code later starts compacting or rewriting the history between requests.